Two things must reach each developer machine before Claude Code can work through an LLM gateway: the gateway address and a credential. Delivery is either central, through managed settings, or manual, with developers entering values the administrator provides, and the choice doesn't change which variables apply. For most organizations that pair is enough, with further variables added only when the gateway setup calls for them. The address goes in `ANTHROPIC_BASE_URL`, which directs model requests to the gateway. Rollouts that use a provider-specific variable, for example `ANTHROPIC_BEDROCK_BASE_URL`, are the exception.